**`AwsLambdaReceiver` and User OAuth in Zoom Rivet**

`AwsLambdaReceiver` is a Zoom Rivet receiver with limitations that must be handled explicitly, according to the Rivet SDK skill in the partner-built Zoom plugin for Claude. The skill raises this in connection with User OAuth, whose behavior depends on which receiver is chosen. In Rivet, module clients are instantiated with both auth options and receiver options.